**Q: I'm reviewing the outputs of my Agent Skill's eval runs by hand. Where should my notes go, and what do I write for a test case that looked fine?**

Record feedback for each test case and save it in the eval workspace, the directory that holds your eval results. One option is a `feedback.json` placed alongside the eval directories, mapping each eval name to your comment:

```json
{
  "eval-top-months-chart": "The chart is missing axis labels and the months are in alphabetical order instead of chronological.",
  "eval-clean-missing-emails": ""
}
```

For a test case with no problems, leave the comment empty, as with `eval-clean-missing-emails` above. Empty feedback means that the output looked fine and the test case passed your review.